**The other side just sent our agreement back covered in tracked changes, and I have a call soon. Can Claude help me figure out what matters?**

Yes. When a counterparty returns a document with tracked changes, often called redlines, Claude for Word can read those revisions and summarize what was changed. Claude for Word is the add-in that runs inside Microsoft Word on Pro, Max, Team, and Enterprise plans.

To prioritize, ask Claude to group the changes by severity or to flag the ones worth pushing back on. Two prompts that fit are "Which of these redlines are dealbreakers?" and "Summarize what the other side changed and flag anything that's worth discussing." Check the result against your own requirements and your firm's standard positions before relying on it.